`86400` seconds, or 24 hours, is the value that `max_jwt_lifetime_seconds` must have on an Anthropic federation issuer serving Azure managed identities. The field caps the lifetime of Microsoft Entra tokens the issuer accepts. Azure can issue these tokens with a full day between the `iat` and `exp` claims, keeps each resource's token cached for that window, and has no mechanism to refresh it early.

```json
{ "max_jwt_lifetime_seconds": 86400 }
```

The longer limit also means that a leaked Entra token can be exchanged for longer. Disable the federation rule if a token leaks.